**claude plugin eval**

`claude plugin eval` is a Claude Code command-line command for testing a whole plugin. It applies when a custom skill is packaged as part of a plugin, a bundle that can hold several skills or a skill and its connector. The command grades eval cases that you write yourself and compares the outcome against a run without the plugin.

```bash
claude plugin eval
```